**Q: I've written plenty of tech specs in Notion. I figured the spec skill in Notion Memory just summarizes them, right?**

Summarizing isn't how the plugin's listing describes it. The skill, notion-spec-to-implementation, is included in the Notion Memory plugin on the Claude marketplace, and it turns product or tech specs into concrete Notion tasks that Claude Code can implement. It does this by breaking spec pages down into detailed implementation plans, with clear tasks and acceptance criteria. The input can be either a product spec or a technical one, and the output is work laid out as tasks in Notion for Claude Code to carry out.